**Q: My Claude Managed Agents handler crashed reading `stop_details.type` on a turn that completed just fine. `stop_details` was null. Is data missing from the event?**

Nothing is missing. In Claude Managed Agents, `stop_details` is `null` on every turn that wasn't refused, so a normal completed turn gives you exactly what you saw. Your handler needs a null check before it reads `type`. In Python, with the `session.status_idle` event parsed into a dictionary named `event`:

```python
details = event.get("stop_details")
details_say_refused = details is not None and details.get("type") == "refusal"
```

Don't reverse the rule and conclude that a null `stop_details` proves the turn went through. `stop_reason.type` can be the only field that says `refusal`, so check it too.